# Comparison: the Claude Team plan for scientists and Anthropic's standard plans

Anthropic's Claude Team plan for scientists differs from Claude Team and Claude Enterprise in who it serves and how it is priced. Anthropic says the two standard plans offer the same capabilities.

| | Claude Team plan for scientists | Claude Team and Claude Enterprise |
|---|---|---|
| Intended for | Verified research groups | For-profit organizations and anyone who doesn't meet the scientists plan's eligibility criteria |
| Capabilities | Everything in Claude Team | The same capabilities |
| Pricing | Promotional: Standard seats free, Premium seats $15 per month | Standard pricing |
| Where to start | Apply and complete verification | Compare plans at claude.com/pricing or contact Anthropic's sales team |

**What "everything in Claude Team" covers.** The scientists plan includes shared projects, Claude Science, Code, Cowork, file creation, built-in plugins for research databases, single sign-on, and central billing and administration. A group must buy at least 1 seat.

**Limits on the promotional price.** The free Standard seat and the $15 monthly Premium seat are offered to a limited number of groups, and Anthropic does not guarantee them. Final pricing is confirmed after verification at sign up. The rates last for 12 months, counted from when the group signs up.

**When the promotion ends.** Once the 12 months have passed, seats on the scientists plan renew at the plan's then-current price. Anthropic will notify admins before the renewal takes place.